At a logistics company, staff were given an AI chat window, yet their real tasks live elsewhere and the chat goes mostly unused. The office manager wonders whether any product was designed around this problem. monday.com noticed the same pattern across its customer base: many enterprises want to put AI to work but often stall at an AI chat that runs parallel to where they actually do the work. Its response was to treat agents as teammates. Each monday agent receives a name and an avatar, together with access permissions and restrictions. Colleagues hand it work through triggers and mentions in the monday platform. According to claude.com's August 2026 article, embedding agents in workflows and letting people interact with them as with colleagues turned agentic AI from an abstract concept into a concrete, actionable one.